Contacting a product manager about a flagged launch is left to counsel, who reaches out if needed after seeing a post in the legal channel. The full launch review is likewise a human's job, and tickets keep their status, so no launch gets blocked by automation here. These limits are set out under "What it does NOT do" in the file defining launch-watcher, the tracker-monitoring agent of the Product Counsel Plugin in Anthropic's claude-for-legal repository.